Michigan's MDHHS Medicaid Provider Manual is one monolithic PDF of about 23 MB, issued quarterly, according to the state Medicaid policy checklist in the fraud-detection skill of Anthropic's anthropics/healthcare repository. Individual chapters have no URLs of their own and exist only as bookmarks inside the file. The checklist records that the command-line download tool curl works for fetching it.